`predefined_agents` is the list, under `workflows` in the `multiagent` block, where you name agents for workflows in Claude Managed Agents (beta). A workflow is a program the agent writes to run many agents. When a run's thread runs one of those listed agents, the thread's `agent` field shows that agent's `id` and `version`, just as the thread of a subagent you listed does. A thread running an inline agent, meaning one the workflow itself defines, looks different: its `agent` has `type` `inline` and carries neither `id` nor `version`.